# How to Find and Examine a Market Trend with the competitive-brief Skill

Anthropic's product-management plugin includes a skill called competitive-brief, which creates a competitive analysis brief for one or more competitors or a feature area. Its guidance on market trends can be followed in three steps.

**Step 1: Look in seven places.**
- Industry analyst reports from Gartner, Forrester and IDC, for market sizing and trends
- Venture capital, where investment themes show what investors see as opportunity
- Conference themes, including the topics that draw the biggest audiences
- Technology shifts, meaning new platforms, APIs or capabilities that enable new product categories
- Regulatory changes that create requirements or opportunities
- Customer behavior changes, such as mobile-first, AI-assisted or privacy-conscious expectations
- Talent movement, meaning where top people are going and which skills are in demand

**Step 2: Put each trend through the Trend Analysis Framework.** The framework has six questions:
1. What is changing? Describe the trend clearly and specifically.
2. Why now? The driver may be technology, regulation, behavior or economics.
3. Who is affected? Name the customer segments or market categories.
4. What is the timeline? It may be happening now, in 1-2 years, or in 3-5 years.
5. What is the implication for us? State how it should influence product strategy.
6. What are competitors doing in response?

**Step 3: Check the trend against your own customer data.** Ask whether your customers are requesting this or experiencing the change. The skill warns against "trend of the year" hype cycles, because many trends that dominate industry conversation do not materially affect your customers for years.